`/compliance-audit` is a slash command in the Opsera DevSecOps plugin from the Claude plugin marketplace. It assesses how a codebase aligns with SOC2, HIPAA, PCI-DSS or ISO 27001:

```
/compliance-audit
```

The plugin's listing describes the auditing as evidence-based. It says the audit maps the codebase against these frameworks and produces remediation roadmaps.